**`SessionMessage`**

`SessionMessage` is the item type returned by `get_session_messages()` in the Claude Agent SDK for Python, version 0.1.51 or later. Each one represents a message from a stored session and has three parts. Its `type` is either `"user"` or `"assistant"`, its `uuid` identifies the message, and its `message` is a dict shaped like a message in the Anthropic Messages API, with `role` and `content`.

```python
from claude_agent_sdk import get_session_messages

for m in get_session_messages(session_id, directory="/path/to/project"):
    print(m.type, m.uuid, m.message.get("role"))
```